The prototype of a travel agency's itinerary agent has its secrets pasted into the system prompt: one for Asana's tool server and one for a flight-data service called from the shell. The developer wants a proper home for both.

In Claude Managed Agents that home is a vault, a store of credentials that Anthropic manages on your behalf. Keys placed in the system prompt or user messages persist in the session's event history, so they should come out. Vault credentials fall into two categories:

- **MCP credentials**, of type `mcp_oauth` or `static_bearer`, authenticate to MCP (Model Context Protocol) servers. The Asana login belongs here.
- **Environment variables**, of type `environment_variable`, serve clients that take their secret from an environment variable. The flight-data key belongs here, though this type is not yet supported on self-hosted sandboxes.

The vault is attached with `vault_ids` when the session is created.